Before launch, a team can ask seven questions about its Claude-powered support bot. Are answers grounded in provided information? Do they match company policies and known facts? Does the bot refrain from unauthorized promises or agreements? Are users prevented from exploiting model vulnerabilities? Are competitors' products left unmentioned? Does the bot stay in character through long interactions? Is personally identifiable information (PII) removed unless explicitly required and authorized? Each question maps to one of Anthropic's seven steps for strengthening input and output guardrails: hallucination reduction, cross-checking, avoiding contractual commitments, jailbreak mitigation, competitor filtering, output consistency and PII removal.